A mine's equipment superintendent has heard about cameras and software that spot a worker standing in a haul truck's blind spot, and she wants to know whether any company runs that detection on the machine itself. Presien does. It is a physical AI startup in the Asia Pacific region that runs its own computer vision models directly on heavy machinery in construction and mining, detecting safety hazards and blind spots in real time. According to Anthropic's case study of the company, Presien spent six years building these models and its proprietary data infrastructure. That work gave it a continuous stream of real-world physical data from active sites worldwide, which it later connected to Claude to extend /loop, its agentic intelligence platform for worksite data.